To submit several Claude message requests as one job from PHP, collect them in an array and hand that array to the Message Batches API. In the Claude API PHP SDK, the array goes in the named argument `requests:`, and the method that receives it is `create()` on `$client->messages->batches`.

```php
$requests = [
    ['customID' => 'req-1', 'params' => [...]],
    ['customID' => 'req-2', 'params' => [...]],
];
$batch = $client->messages->batches->create(requests: $requests);
```

Here `[...]` stands for the message parameters of each request.